A platform team lead has accumulated long instructions and several scripts to keep a coding agent on task. A new model has just been released, and he wonders how much of that scaffolding he still needs.

The README of anthropics/cwc-long-running-agents speaks to this directly. It calls the agent-maintained handoff, in which the agent keeps its own progress notes and commits for the next session, "the layer most sensitive to model capability." Its stated reason is that "newer models drift less and self-scope better." It therefore advises re-evaluating how much of `CLAUDE.md` is still needed after each model release.

The method is a pattern the README names "Re-simplify on model upgrades": after each model release, comment out harness pieces one at a time and see what is still load-bearing. For background, it points to the Claude blog post "Harnessing Claude's Intelligence."